A CFO has a board meeting in twenty minutes and asks Claude Code for a full-year export covering every asset her large organization holds. Last week a small export arrived almost instantly, so she expects the same.

The tres-report-create skill in the TRES Finance plugin says report time varies widely. According to the skill, small reports finish in seconds, while large ones, meaning many assets, wide date ranges or large orgs, can take minutes to hours. The skill therefore tells Claude to set expectations early. Her request matches all three conditions, so Claude should tell her at the start that it may take a long time. Claude polls the report about every 60 seconds, up to 10 times, and shares the `link` once `status` is `DONE`.